`api.wif.federationRuleId`, `api.wif.organizationId` and the other `api.wif.*` values of Anthropic's MCP tunnel Helm chart (Claude Platform research preview) are identifiers, not secrets. Helm keeps them in its release-history Secrets, and that is not a risk. The sensitive data at rest is elsewhere: the setup component writes the tunnel token and TLS private keys into the `mcp-tunnel` Secret. Apply the organization's standard practices for protecting Kubernetes Secrets to the namespace that contains it.